**Where's the legal hold button for Claude Desktop conversations in the Claude for Government admin portal?**

There isn't one. Administrators cannot place a legal hold on Claude Desktop conversations in Claude for Government: the admin portal offers no hold, and no setting prevents users from deleting their own history.

If you need to keep a copy of someone's history, back up that user's data. Conversation content is stored on the user's device, so the backup means copying the folders that hold the user's Claude Desktop data with your endpoint management tools. Data from the web app, Claude for Government Web, is covered by its own separate records guidance.